Node's `os.homedir()` and `path.join()` build the full path to a home-directory plugin for the TypeScript Claude Agent SDK. The result goes into the `plugins` option next to a project plugin, so a single session loads both. Here the second entry points at `shared-plugin` under `.claude/custom-plugins` in the user's home directory:

```typescript
import * as os from "node:os";
import * as path from "node:path";

plugins: [
  { type: "local", path: "./local-plugin" },
  {
    type: "local",
    path: path.join(os.homedir(), ".claude", "custom-plugins", "shared-plugin")
  }
];
```